**Who is executing each tool? I want to label calls on our dashboard.**

Read `tool_info.type` on each `tool_use` block in the tool call frames that Inference hooks (Claude Enterprise only) sends your AI security server:

- `"platform"`: the Claude API runs it while serving the request.
- `"application"`: Anthropic runs it as part of the application that made the request.
- `"third_party"`: it lives on a server Anthropic knows of, such as a connector or an MCP server. That doesn't imply Anthropic vetted the server.
- `"client"`: any other tool, usually run by the application calling Claude.

Add an "other" bucket, since new values might appear. When one does, respond with a verdict instead of an error, and don't count on any other `tool_info` field being there.